**Q: Which Bigdata.com tools in Claude deal with watchlists?**

Five of the tools in Bigdata.com's Claude marketplace listing have "watchlist" in their names. Four follow a verb-first pattern: bigdata_create_watchlist, bigdata_get_watchlist, bigdata_edit_watchlist and bigdata_delete_watchlist, covering create, get, edit and delete. The fifth, bigdata_watchlist_search, reverses that order and puts the word watchlist before the action, which is worth remembering when typing the name exactly. Anyone scanning the Bigdata.com tool list in Claude for watchlist support will find this set of five, all starting with the bigdata_ prefix.